To finish a podcast episode, an editing tool has Claude Opus 5.5 plan the cuts, then passes the same conversation to Claude Haiku 5.5 for chapter titles. The developer expected the titles to build on the planning thoughts, and considered pasting notes in by hand.

Under preserved thinking, which determines whether a model can use thinking blocks sent back from earlier turns, Claude Haiku 5.5 can't read blocks from Claude Opus 5.5 or Claude Opus 5, and neither can Claude Sonnet 5.5. The API drops those blocks for the request without an error or a charge.

Blocks from both Opus models are read by Claude Fable 5.2, Mythos 5.2, Fable 5.1, Mythos 5.1, Opus 5.6, Opus 5.5, and Sonnet 5.6. For a second step that keeps the planning reasoning, Claude Sonnet 5.6 works: swap the model ID and send the full history with its thinking intact.